**One report per production day, ready before the meeting**

To have the page in place ahead of the morning production meeting, it is emitted overnight by Chain 3, the overnight run in the Claude for Manufacturing plugin. Should the run happen twice for one production day, the later run rewrites the existing report for that day instead of adding another beside it. The skill that produces the report, `daily-production-report`, calls this property being idempotent.